`pia-generation`, a skill in the privacy-legal plugin of anthropics/claude-for-legal, requires a Privacy Impact Assessment (PIA) that replaces an earlier one to reconcile with it, using this template:

> "This PIA supersedes the [date] PIA because [reason — scope change, new data category, vendor change, regulatory change]. Conclusions carried over: [X]. Conclusions revised: [Y, because Z]."

The skill's reasoning is that a PIA silently producing different conclusions on the same activity is a contradiction a reviewing attorney cannot see.